Anthropic's commitment to responsible AI in higher education rests on a conditional belief: the company says AI can fundamentally transform education for the better, but only if educators and higher education institutions lead the charge. It states three commitments. The first is to ensure equitable access, partnering with institutions to make AI-enhanced education accessible to all students regardless of background. The second is to protect privacy and ensure security. The third is to provide transparency by honestly sharing what Claude can and can't do.